An identity token provider is what you give an Anthropic SDK (in Python, through `identity_token_provider`) so that it can run Workload Identity Federation for an Azure workload. At runtime the workload fetches its Microsoft Entra token, that token is exchanged at `POST /v1/oauth/token`, and the returned access token is used to call Claude. The SDK takes over the exchange and the refresh loop. In SDKs where the option accepts a token provider, the provider is invoked again on every refresh.